**Platform availability of `inline-tools-2026-09-15`**

`inline-tools-2026-09-15` is the beta header that allows a tool's definition to be changed by value in the middle of a Claude conversation. By value means that the `tool_addition` block carries the whole definition, as `{"type": "tool_definition", "definition": {...}}`, instead of pointing at a declared tool by name. Four platforms offer it: the Claude API, Claude Platform on AWS, Claude Models on Google Cloud (Anthropic managed) and Microsoft Foundry. Bedrock Mantle and Vertex have only the by-reference header, `mid-conversation-tool-changes-2026-07-01`.